**Q: I'm copying the Zoom plugin's join code from memory. The option for the meeting password is plain `password`, isn't it?**

No, the option is `passWord`, with a capital W. In the Pattern 3 frontend example of the Zoom plugin in anthropics/knowledge-work-plugins, `ZoomMtg.join()` receives `signature`, `sdkKey`, `meetingNumber`, `passWord` and `userName`. The ordering matters in that example as well: `join()` is called inside the `success` callback of `ZoomMtg.init()`, and the in-meeting event listeners are registered in the `success` callback of `join()`.

```javascript
ZoomMtg.join({
  signature: credentials.signature,
  sdkKey: credentials.sdkKey,
  meetingNumber: credentials.meetingNumber,
  passWord: credentials.password,
  userName: userName,
  success: () => {
    subscribeToMeetingEvents();
  },
  error: (err) => {
    console.error('Join error:', err);
  }
});
```

Here `credentials` is the backend's JSON response, and `subscribeToMeetingEvents()` registers the listeners.